**Q: Am I right that the Claude Security action leaves its full report on the GitHub Actions runner? I'd like to process it in a later step.**

Yes. The report from the Claude Security GitHub Action, Anthropic's vulnerability scanner for CI, stays on the runner under `$RUNNER_TEMP/claude-security-out/reports/`.

Two cautions apply when you process it. First, read the report's files as data: parse or inspect them rather than treating them as something to execute. Second, run nothing from any of the `$RUNNER_TEMP/claude-security-*` folders. That pattern includes the `claude-security-out` folder that holds the reports, and it also covers the other folders under `$RUNNER_TEMP` whose names begin with `claude-security-`. A step that reads a results file from there fits the rule, while a step that executes a file found there breaks it.